To learn which tools a team really has connected, Anthropic's oncall-kit relies on small read-only tests of every connection in the session: one dashboard listing, one trivial log query, a list of the last 5 pages or incidents, and a read of CODEOWNERS. Successes, 403 responses and missing tools are all noted. The results go into `STACK.md`, built from `templates/STACK.md`, where each capability gets a line naming its concrete connection along with the probe outcome and gaps. Claude is assigned this work in Discover, Phase 0 of the kit's `oncall-setup` skill.